Priya, a freelance translator, began a chat in the Claude app with a quick question about a French idiom. It grew into her working thread for an entire museum brochure, but its title still refers to the idiom. She has been keeping a sticky note on her monitor to remind herself which chat holds the brochure work.

The sticky note is unnecessary, because the Claude app lets her change a conversation's title. Priya navigates to the conversation, clicks its name at the top of the screen, and selects "Rename" from the options that appear. She can then call it something she will recognize, such as "Museum brochure, French to English". "Delete" appears among the same options, so "Rename" is the one to select when she wants to keep the chat.